**Sections 5.5 and 5.3 in the clinical-trial-protocol skill**

Section 5.5, Strategies for Recruitment and Retention, in the clinical-trial-protocol skill (Anthropic's anthropics/healthcare repository) describes how participants are identified, through clinic populations, registries, advertisements or referrals. It notes that recruitment materials are subject to institutional review board (IRB) approval, lists retention strategies such as regular communication, flexible scheduling, minimizing participant burden and reimbursement for time or travel, and gives the target enrollment rate and enrollment period. Section 5.3, Lifestyle Considerations, covers dietary and activity restrictions, if any, and refers back to the inclusion criteria for contraception.